**Q: Edge case I hit while testing: an edit request from Claude's memory tool pointed at a folder. Do I need a special "is a directory" message?**

You don't. The two editing commands of the Claude API memory tool (`memory_20250818`), `str_replace` (replace text) and `insert` (add text at a line), apply only to files. If `path` turns out to be a directory, the recommended behavior is for your handler to answer with a "file does not exist" error.

Each command has its own wording for that error. For `str_replace` it is `"Error: The path {path} does not exist. Please provide a valid path."`, and for `insert` it is `"Error: The path {path} does not exist"`. Other commands treat directories differently: `view` lists them, `delete` removes them recursively, and `rename` renames them.